**Moving from plain responses to streaming. Does anything about server-side fallback change?**

*It's been smooth so far and I'd like to keep it that way!*

Streaming adds two things to handle in this beta (header `server-side-fallback-2026-07-01`).

First, a refusal that arrives while a tool-use block is open in the stream isn't retried by the API. Your code has to retry that request, and it should redeem the fallback credit when it does.

Second, the model name can mislead you. If the fallback happens partway through the stream, `message_start` has already gone out naming the model you requested. Take the model from the `to.model` field of the last `fallback` block instead.